# Briefing: Lead Times, Costs and Measurement for a Webinar Campaign

**Subject.** Guidance from the campaign-plan skill in Anthropic's marketing plugin (`anthropics/knowledge-work-plugins`) that bears on promoting and measuring a webinar.

**Lead times for supporting content.** The skill's production timeline benchmarks fall into two groups. The assets measured in business days are social media posts at 1-2 (draft, design, schedule), an email campaign at 2-3 (copy, design, test, send), a blog post at 3-5 (research, draft, review, publish), and a landing page at 5-7 (copy, design, development, QA). The assets measured in weeks are video content and an ebook or whitepaper, each at 2-4 weeks. Video moves through script, production and editing, whereas an ebook or whitepaper moves through outline, draft, design and review.

**Budget handling.** Among the skill's budget optimization principles is the instruction to account for production costs and not just media spend. A contingency of 10-15% is to be included for unexpected opportunities or overruns. Budget is to be shifted monthly according to performance data instead of being set once and forgotten.

**Measuring the result.** Five success metrics are listed for an event or webinar campaign:

1. Registrations indicate the interest generated.
2. Attendance rate is the conversion from registration.
3. Engagement during the event covers questions, polls and chat activity.
4. Post-event conversions are the leads or pipeline that come from attendees.
5. Content repurposing reach is the downstream audience gained from recordings.

The last two metrics concern what happens once the event is over, so measurement continues past the event date.